The Setting tag of the Zoom Number Management API groups four operations, all of them GET requests. As inventoried in the Zoom plugin for Claude, they list ported numbers, get ported number details for an order, list SIP groups and list BYOC SIP trunks, in the order shown here:

```
GET /number_management/ported_numbers/orders
GET /number_management/ported_numbers/orders/{orderId}
GET /number_management/sip_groups
GET /number_management/sip_trunks
```